**Q: Our alerting lumps all Claude 429s together as "throttled." Finance wants a separate alert when we run out of monthly budget headroom. What can I match on?**

On the Claude Messages API, match on `error.details.error_code`. A 429 where that field equals `enforced_spend_limit_reached` means your usage tier's monthly spend cap has been reached. That is a different cause from exceeding the per-minute limits on requests, input tokens or output tokens.

A separate alert makes sense, because the handling differs too. Retries of this 429 fail until access resumes, so backoff logic won't clear it and your workers should stop resending. As a second signal, the spend-cap 429 comes without the `retry-after` header that normally says how many seconds to wait.